Developers using Claude prompt caching choose between two lifetimes but have no choice of cache type. Left alone, a cached prompt prefix has a 5-minute lifetime; setting the 1-hour duration makes it last longer. Either way the type is the same, as the Claude API supports just one. In a Python request it appears as `cache_control={"type": "ephemeral"}`, and its name is `ephemeral`.